Accuracy and cost per classification are the two key metrics in Anthropic's example evaluation for Claude ticket routing. Accuracy comes from comparing the intent Claude predicts with the actual intent of each test case. Cost per classification is calculated from the API call's token usage. A team might need to assess further axes, depending on which factors matter to it.